Two business days after the compliance deadline is the typical date for a follow-up check-in on a sent demand letter. That check-in goes on the calendar along with the deadline itself, and an escalation plan with a next step and date is set for the case where no response arrives. Earlier come delivery by certified, email or both, keeping proof of delivery, and copies to the distribution list. These steps are the "Send mechanics" and "After send" parts of the checklist written by `/demand-draft` in Anthropic's litigation-legal plugin.